During a code review, a security analyst sees that a demo finance agent may search the web but may not open arbitrary links. He asks why the two are treated differently. The CopilotKit finance assistant quickstart, in Anthropic's claude-quickstarts repository, disables the `web_fetch` tool and keeps `web_search` on.

Its README gives two reasons for disabling `web_fetch`. Fetching arbitrary URLs is "the classic path for injected instructions to reach the model," and the tool has no domain allowlist. The choice is part of a setup aimed at a small blast radius, adopted because the app's chat endpoint has no auth. `web_search` stays enabled because the assistant uses it for current rates and limits.